Diego's property management agent assembles its custom prompt from several modules. After a merge, two modules each insert the divider between fixed and changing text, and one code path inserts none. He needs to know what gets sent in each case.

The divider is `SYSTEM_PROMPT_DYNAMIC_BOUNDARY`, used in the array form of `systemPrompt` in the TypeScript Claude Agent SDK (Python has no array form). When it appears more than once, the first marker is the split and the SDK removes the rest:

```typescript
systemPrompt: [rules, SYSTEM_PROMPT_DYNAMIC_BOUNDARY, building, SYSTEM_PROMPT_DYNAMIC_BOUNDARY, tenantRequest]
```

Here `rules` is the first block, and `building` and `tenantRequest` share the second. With no marker at all, the SDK joins every string into one block, the same as passing a single string. Splitting requires Claude Code v2.1.334 or later outside the Claude API and Claude Platform on AWS, or with pre-release capabilities off.